**Reporting which plugin build is live**

An inventory that lists the newest version of each Claude Enterprise plugin can misreport what members are using. Newest and live usually coincide, since an unpinned plugin (`served_version_pinned` is `false`, the default) normally serves whatever arrived last. They part ways when a stored version is held back until its content scan finishes. A report built on the Plugins API should therefore take the live build from `served_version_id` and treat `latest_version_id` as nothing more than the pointer to the most recent version.